# Configuration review: a Cowork device policy meant to list no content

**Proposed change:** for Cowork OpenTelemetry monitoring (Team and Enterprise plans), push the `otlpContentCapture` managed configuration key to all devices with an empty string as its value, so that events carry metadata only.

**Comment 1: the value is wrong.** Claude Desktop reads an empty string as if the key weren't set. An empty list is these two characters:

```
[]
```

Deploy it with the device management tool to each operating system's managed configuration location, and note that it takes effect only when Claude Desktop restarts.

**Comment 2: why unset and `[]` look alike in testing.** With no saved **Content capture** selection for the organization, a session on the user's computer sends metadata only in both cases on current Claude Desktop versions. A populated list would by default send its categories, adding model response text when `userPrompts` is listed. The difference matters elsewhere: on first-party deployments, some older versions send user prompt text, model response text, and `toolDetails` content when the key isn't set.

**Comment 3: the key doesn't secure cloud sessions.** If the organization's saved selection includes a kind of content, the key alone is not a reliable way to hold it back from a session that runs in the cloud. The selection itself has to leave it out.

**Comment 4: consider an empty selection.** A saved selection counts as set even with every checkbox clear. If the checkboxes show and nothing is saved yet, go to **Organization settings > Data and privacy** and click **Save with none selected** under **Monitoring**. The button shows once other changes are saved.